**What should my code expect back from a cache pre-warm call?**

*I'm writing a startup check for our Claude API warm-up request and need to know what success looks like.*

A pre-warm request, one sent with `max_tokens: 0` to write the prompt cache ahead of traffic, returns immediately after prefill. Expect three things in the response:

- `content: []`, because nothing is generated
- `stop_reason: "max_tokens"`
- a populated `usage` block

Your check should accept the empty content and that stop reason as the normal result. On billing, zero output tokens are charged, but the call still costs something: the tokens reported in `cache_creation_input_tokens` carry the normal cache-write charge.